**Q: For RBAC group members in the Go SDK, I pass the group ID to `List` and `Add`. I'll do the same for `Remove`, right?**

No, `Remove` expects a different ID in that position. In the Anthropic Go SDK (anthropic-sdk-go), the string argument of `client.Organization.RBACGroups.Members.Remove` is the user ID, whereas `Members.List` and `Members.Add` take the RBAC (role-based access control) group ID there. Both IDs are plain strings, so the Go compiler won't catch a mix-up. The full argument list is a `context.Context`, the user ID, and a body of type `anthropic.OrganizationRBACGroupMemberRemoveParams`. The call sends DELETE /v1/organizations/rbac_groups/{rbac_group_id}/members/{user_id} and returns `*anthropic.DeletedRBACGroupMember` with an `error`.

```go
// body: anthropic.OrganizationRBACGroupMemberRemoveParams
removed, err := client.Organization.RBACGroups.Members.Remove(ctx, userID, body)
```